**A colleague sent me Anthropic's webinar "Claude Code Best Practices: Power User Insights from Lightspeed Portfolio Companies." I'm guessing it's just Anthropic staff walking through features, with nothing from people who use the tool at other companies. Is that right?**

No, the on-demand webinar features real Claude Code power users. Adam Mhatre, co-founder and CTO of Photonium, and Matt Moore, founder and CTO of Chainguard, are featured speakers alongside Thariq Shihpar of Claude Code at Anthropic. According to Anthropic's description, the power users share three kinds of material: advanced techniques, quantified insights on ROI (return on investment), and practical guidance on evolving from traditional coding to AI-powered development supervision.